**A two-person team with no wish to run containers**

Two developers are building a grading dashboard for teachers. They want Claude to script lookups across whole classes, and they have begun sketching a container service to run that code safely. Neither wants to maintain it.

Anthropic-managed programmatic tool calling removes that work. It is a managed version of sandboxed execution with an opinionated Python environment, and both environment and instructions are optimized for Claude. Anthropic handles container management, code execution and secure tool call communication. It is safe and secure by default and is enabled with a tool definition, leaving no infrastructure to run.

It is the right choice on a supported platform and model when a team does not need its own execution environment. Claude Sonnet 5.6 on the Claude API's Messages API qualifies, using the code execution tool at version `code_execution_20260120` or later.